The cold-start-interview skill of the `regulatory-legal` plugin, in Anthropic's `claude-for-legal` repository, gives a reason for checking user-stated legal facts during setup. The interview writes the plugin's configuration file, CLAUDE.md, and a wrong fact written there propagates into every future output. In the skill's own words, catching such an error at this stage "is one of the highest-leverage moments in the product."